**Reading a thinking stream, event by event**

When a Claude API Messages request streams with `thinking={"type": "adaptive", "display": "summarized"}`, the response arrives as content blocks, and each block arrives as events. This table maps what a Python SDK loop sees to the field it reads.

| `event.type` | `event.delta.type` | Field to read | Meaning |
|---|---|---|---|
| `content_block_start` | not used | `event.content_block.type` | A block is opening, such as `thinking` or `text` |
| `content_block_delta` | `thinking_delta` | `delta.thinking` | A piece of the thinking summary |
| `content_block_delta` | `text_delta` | `delta.text` | A piece of the answer |

The last two rows share an outer event type. Checking `event.type` alone therefore cannot tell summary from answer, and the loop needs a second check on the delta's own type.

Two traces are both valid. In the first, Claude thinks:

1. A `content_block_start` event reports `thinking`.
2. `thinking_delta` deltas deliver the summary.
3. The block's signature comes last.
4. A `content_block_start` event reports `text`, and `text_delta` deltas deliver the answer.

In the second, Claude skips thinking, which it is free to do, and the trace begins at step 4. Printing the reported block type as a label, such as `[thinking]` or `[text]`, gives correct headings for either trace.

Step 3 matters for multi-turn use. Neither printed field holds the signature, so an application that continues the conversation should assemble the final message with the SDK's helper, which keeps it.